A consultant plans a live demo in which a notebook produces a spreadsheet, a short slide deck and a PDF. She needs to know how much of her slot each file will consume.

The Skills Cookbook in anthropics/claude-cookbooks demonstrates generating such documents with Skills, packages of instructions, code and resources that give Claude specialized capabilities. Its guide, `skills/CLAUDE.md`, recorded the times it actually observed:

- Excel took about 2 minutes.
- PowerPoint took about 1-2 minutes, for simple presentations of 2-3 slides.
- PDF took about 1-2 minutes.

The guide adds that generation times are consistent at 1-2 minutes for well-scoped examples. These are the cookbook's own observations, and the PowerPoint figure covers only simple decks of two or three slides, so the consultant should keep her demo files similarly small if she budgets with these numbers.